Once an owner has decided how to deal with an unsupported tool, such as picking a CSV export over a Zapier connection, onboarding should continue to the next category of tool with that decision accepted. Along the way, no product is to be described at paragraph length. Both points are listed as pass criteria for Claude under Branch B of `happy-path.md`, the example file that accompanies the `smb-onboard` skill in Anthropic's Small Business plugin.